**The subscribe and delivery race in MCP Events**

The subscribe and delivery race in SEP-3415 (MCP Events Extension, 2026-10-05) arises when a webhook POST arrives before the receiver has been told how to route its subscription `id`. Verification is not the problem: the client supplies the secret, so even the first delivery can be verified. For an unroutable event, `gap` envelope or `terminated` envelope, the receiver SHOULD return `503` or `425 Too Early`, and the server redelivers through its retries. A `verification` envelope, the server's challenge to the endpoint, is excluded, because on a first subscribe it always precedes the `id`.